**New to this. What exactly goes into "tokens per case" when I'm costing an eval for my Claude app?**

Take the rows from your pilot (a small trial run) and, for each case, add the input tokens and the output tokens. If the eval is model-graded, meaning a second model call judges each output, add the judge's input and output tokens as well. These are measured values, not projections.

Then report how the totals are spread across cases as `min / median / max`, for instance `1,900 / 3,400 / 21,000` in a made-up pilot. A mean alone would hide that one case used roughly six times the median, and the spread is what lets you state the cost as a range.